`"$defaults"` is a literal string that keeps the built-in rules in a Claude Code `autoMode` list when you add your own. Include it in every list you set, whether `environment`, `allow`, `soft_deny`, or `hard_deny`, so you don't lose what the auto mode classifier holds by default.

```json
{
  "autoMode": {
    "hard_deny": [
      "$defaults",
      "Never send repository contents to third-party code-review APIs"
    ]
  }
}
```

Each section is evaluated independently. Setting `environment` alone leaves the default `allow`, `soft_deny`, and `hard_deny` lists intact.